The Claude Cookbook recipe "Tool search with embeddings" (November 24, 2025) demonstrates client-side tool search, where Claude finds tools through a `tool_search` tool backed by embeddings, on a small set of tools for the sake of clarity. As a follow-up, it suggests scaling to larger libraries: testing with hundreds or thousands of tools to see how the pattern performs at production scale.